A city library's IT administrator, Farah, has two tickets for Claude API projects. One asks for catalog entries to be generated for donated books, following the same procedure each time. The other asks for a helper for reference librarians, whose patrons bring questions nobody can forecast.

The deciding question is whether the exact requirements can be predetermined. Workflows, which are predefined series of calls to Claude, fit well-defined processes and deliver the reliability and predictability that most production applications need. Agents, in which Claude plans how to use a set of basic tools, fit scenarios where requirements can't be fixed in advance, such as unpredictable, varied user requests that require creative problem-solving.

Farah assigns the cataloging ticket to a workflow, since its procedure is settled. The reference helper becomes an agent, and she accepts that it will be harder to test and evaluate.